Ask one question first when locating the certificate authority (CA) certificate to fingerprint on a Claude Enterprise MCP tunnel, release 3.0.0 or later: does the install use your own server certificate? If it does, the deployment type is irrelevant, and you need the `ca.crt` of whichever CA signed the deployed `tls.crt`, even if a newer CA exists. Otherwise the deployment decides. Docker Compose keeps it at `data/ca.crt` in the deployment directory (on the first host when hosts were added), and Helm stores it under the `ca.crt` key of the Kubernetes secret `mcp-tunnel`, or the secret carrying your install's name.